Update API Key is the Claude API endpoint for updating one of an organization's API keys, identified by its ID in the path. It shares that path with Retrieve API Key, and only the HTTP method differs:

```
POST /v1/organizations/api_keys/{api_key_id}
GET  /v1/organizations/api_keys/{api_key_id}
```

The POST line is Update API Key, and the GET line is Retrieve API Key.